An event sign-up note can go from free text to a populated Go struct in one call to Claude Opus 5.6. Declare a variable, give its address as the schema, and read its fields once the error check passes.

```go
type Signup struct {
	Name       string `json:"name"`
	Vegetarian bool   `json:"vegetarian"`
}

client := anthropic.NewClient()

var signup Signup
_, err := client.Beta.Messages.New(context.Background(), anthropic.BetaMessageNewParams{
	Model:     anthropic.ModelClaudeOpus5_6,
	MaxTokens: 1024,
	Messages: []anthropic.BetaMessageParam{
		anthropic.NewBetaUserMessage(anthropic.NewBetaTextBlock("Extract the sign-up: Omar Ali, vegetarian meal.")),
	},
	OutputConfig: anthropic.BetaOutputConfigParam{
		Format: anthropic.BetaJSONOutputFormatParam{Schema: &signup},
	},
})
if err != nil {
	panic(err)
}
```

Schema generation, transformation and unmarshaling are all done by the Claude Go SDK. This struct-based form of structured outputs is in beta, hence `BetaJSONOutputFormatParam`.